**Q: I'm new to the Anthropic Python SDK. I have the ID of a compliance review item and want to load it. I also looked for a way to list all the items and came up empty. What am I missing?**

A: You haven't missed anything. The items resource has one method, `retrieve`, and it needs the item's ID:

```python
item = client.beta.compliance.review.items.retrieve(item_id)
```

In this snippet `client` is your SDK client and `item_id` is the ID you already have. The call issues GET /v1/compliance/review/items/{item_id} and gives back one `BetaComplianceReviewItem`. Because `retrieve` is the only method on `client.beta.compliance.review.items`, there is no `list` call for items in the Python SDK. The resource is part of the beta namespace, so the path starts with `client.beta`.